A response from `GET /v1/compliance/apps/chats` in the Claude Compliance API has four top-level fields. `data` is an array of chat metadata objects. `has_more` is a boolean that says whether more records may exist beyond the current result set. `first_id` and `last_id` are pagination cursors, each a string or null. The entries in `data` come in chronological order by the request's `order_by` key, which defaults to `created_at`, and chats that tie are ordered by id.